An incident commander counts several incidents still marked open that nobody has touched in days. He asks whether Claude could just clear them out.

The `handoff` skill in Anthropic's On-Call Kit says it may not. The weekly Drift check, the part of the handoff that notices what changed between incidents, includes a "zombie list" of open incidents with no update beyond a templated threshold, written in the skill as `>{{72h}}`. Each entry carries its three-leg staleness evidence, as laid out in the lifecycle part of `ONCALL.md`.

Every entry is framed as "close it or update it", and under the kit's rule 2 these incidents are "never closed by Claude". The commander gets the list and the evidence in the weekly handoff, and closing or updating each incident remains with the people on his team.